**The optional "Set version in server.json" step**

"Set version in server.json" is an optional step in the example GitHub Actions workflow for the MCP Registry (in preview), shown commented out between login and `./mcp-publisher publish`. It takes the version from the pushed git tag by stripping the `refs/tags/v` prefix from `GITHUB_REF`, then uses `jq` to write it to the `version` field of `server.json`.

```yaml
- name: Set version in server.json
  run: |
    VERSION=${GITHUB_REF#refs/tags/v}
    jq --arg v "$VERSION" '.version = $v' server.json > server.tmp && mv server.tmp server.json
```